**Which MCP Inspector version do I need for Server Cards, and what can it do with them?**

You need Inspector 2.21.0 or later, using the web client. That is the graphical mode, and it is the default when you launch without a mode flag:

```bash
npx @modelcontextprotocol/inspector
```

A Server Card is a static JSON document describing a remote MCP server well enough to connect to it. Since 2.21.0 the web client does three things with one. It imports a server from its card, it displays a connected server's card beside the live connection, and it checks how a card is hosted. The card remains advisory throughout, so when the card and the running server disagree, the live value wins.